# Troubleshooting: a plugin seems to be missing from an Agent SDK session

**Symptom:** a plugin passed to the Claude Agent SDK doesn't appear to provide its skills or commands.

**Check the system initialization message.** Plugins that load successfully are listed in this message. With the TypeScript SDK, test for it inside the loop over the messages from `query()`:

```typescript
if (message.type === "system" && message.subtype === "init") {
  console.log(message.plugins, message.skills, message.slash_commands);
}
```

A loaded plugin looks like `[{ name: "my-plugin", path: "/absolute/path/to/my-plugin" }]` in `message.plugins`. The Python SDK uses the `SystemMessage` class and its `data` field:

```python
from claude_agent_sdk import SystemMessage

if isinstance(message, SystemMessage) and message.subtype == "init":
    print(message.data.get("plugins"))
    print(message.data.get("skills"))
    print(message.data.get("slash_commands"))
```

**Search for the prefixed name.** A skill named `greet` is listed in `skills` as `"my-plugin:greet"`. The `slash_commands` list holds plugin commands with the same prefix and includes plugin skills as well, for example `["compact", "context", "my-plugin:custom-command", "my-plugin:greet"]`.

**Confirm the directory level.** If the plugin is absent from `plugins`, check that its path leads to the plugin's root, the folder that contains `skills/`, `agents/`, `hooks/`, `commands/`, or `.claude-plugin/`.

**For a plugin added mid-session, inspect the reload result.** In TypeScript Agent SDK v0.3.301 or later, where `q` is the `Query` object that `query()` returned:

```typescript
const result = await q.reloadPlugins({
  addPlugins: [{ type: "local", path: "/home/user/plugins/another-plugin" }]
});

console.log(result.plugins.map((plugin) => plugin.path));
```

The output covers every plugin in the session and includes the new path if the plugin loaded. A missing path or a rejected call signals a loading problem.